A consultant preparing a client demo has cloned the repository for the Claude Cookbook's MongoDB Atlas recipe for Claude Managed Agents. On the first run, the notebook stops at an assertion reading "Set these in your environment / .env". He has an Atlas cluster but hasn't told the project about it.

Setup takes two commands and one edit. From the repo root, he runs:

```bash
uv sync --all-extras
cp .env.example .env
```

The second command creates his `.env` file from the example. He then opens `.env` and adds `MONGO_URI`, the Atlas SRV connection string for his cluster. If Anthropic authentication isn't already configured on his machine, he adds that as well.

The notebook loads the file with `dotenv.load_dotenv()` and asserts that no required environment setting is missing. It needs Python 3.11+, and a free Atlas M0 cluster is enough.